An access request form at a wildlife-photography marketplace has a blank field labeled "exact role identifier." The developer filling it in captions images through Claude Models on Google Cloud (Anthropic managed) and needs permission to put the stored data under the marketplace's own key.

What she is setting up is customer-managed encryption keys (CMEK): the customer creates and controls a key, and Anthropic uses it to encrypt certain data at rest. For Claude Models on Google Cloud (Anthropic managed), the role is Claude Admin, and the value for the form is:

```text
roles/claude.admin
```

The key for this product is a Google Cloud KMS key, so the Google Cloud KMS setup page is the one to follow. CMEK is optional and is turned on for an eligible organization by contacting the Anthropic account team.